For a quarterly board deck, a developer at a retail chain is asked to chart how the company's Claude Enterprise security controls looked week by week. His script has called the API every Monday and printed the output to a terminal, and he assumed those past calls could be fetched again later.

They cannot, because a call to the Compliance API Security posture endpoint stores no result. Each request evaluates the controls afresh and returns them, and the endpoint accepts no query parameters. To build a history, he has to save every response himself:

```bash
curl --fail-with-body -sS \
  "https://api.anthropic.com/v1/compliance/organizations/91012d09-e48b-438e-a489-1bebfd8fa6f9/security_posture" \
  -H "x-api-key: $ANTHROPIC_COMPLIANCE_ACCESS_KEY" \
  -H "anthropic-version: 2026-10-21" \
  > "posture-$(date +%F).json"
```

The key is a Compliance Access Key with `read:compliance_org_data` or `read:org_audit`, and the `evaluated_at` field in each saved file supplies the chart's time axis.